**`claude auth login` before the first session**

`claude auth login` is a shell command that signs a user in to Claude Code. Run before the first session, it counts as an earlier sign-in, so Claude Code can skip the first-launch login prompt.

```bash
claude auth login
```

Rebuilding a dev container that keeps the credentials in a volume counts as an earlier sign-in too. The prompt can still appear in some cases, for example when the sign-in has expired or on versions before v2.1.290.